If a colleague creates the Azure Key Vault key for Claude's customer-managed encryption keys (CMEK) feature, they need one value from the Claude side before they begin. It fills the placeholder in the key's organization tag:

```bash
--tags anthropic-org-<ORGANIZATION_UUID>=true
```

That value is your Anthropic organization ID, entered as a lowercase UUID with no `org_` in front. Claude Console users find it on the Organization settings page. In claude.ai, open **Organization settings** and then **Organization and access**.